The Windmill HR connector for Claude follows the access rules a user already has in Windmill. Its Claude marketplace listing states the rule in one sentence: "All access respects your Windmill role and permissions." The statement applies to all access, so it covers every feature of the connector, including performance reviews, feedback, 1:1s, pulse surveys, people data, AI recaps and workforce insights.